Sixty-four percent (64%) is the accuracy in producing syntactically correct JavaScript that an Anthropic case study reports for a platform that builds web apps from prompts. The study says accuracy rose to that level and gave web applications a more dependable base. The platform is Lazy AI, and the model it had integrated for coding tasks was Claude 3.5 Sonnet.